Tracking guardrails, performance and cost across rounds takes more than the primary metric when hill-climbing a Claude app on an eval. If the `/claude-api hillclimb` run produces the lite report in place of the full viewer, that single metric is all the report displays. The guardrail, performance, `$/run` and `spend` figures are then found in the markdown status table written after each round.